**New admin here. Our machines already have a status line, a `claudeMd`, and an MCP allowlist in Claude Code's managed settings. Must I re-enter them in the Enterprise Admin Console?**

You don't have to. While a developer is signed in to your organization, the computer's `statusLine`, `claudeMd`, and `allowedMcpServers` apply unless you set them in the console.

Setting your own `allowedMcpServers`, either in the console JSON or with **Allowed plugin MCP servers**, has a side effect: the computer's allow rules for MCP tools, resources, and skills stop applying as well.

Older clients differ. Before Claude Code 2.1.337, `statusLine` stops applying at sign-in, and so does `allowedMcpServers` unless the computer also sets `allowManagedMcpServersOnly`.